Hoping to win over a retired surgeon, an adviser at an SEC-registered firm plans a personal letter offering his services, with a projection of how her savings might grow. Only she will read it, so he assumes advertising rules are irrelevant. The SEC compliance checklist in Anthropic's Claude for Financial Advisors plugin (a July 2026 snapshot) says otherwise. A communication offering advisory services is an advertisement under Rule 206(4)-1, the Marketing Rule, when it goes to one or more persons and includes hypothetical performance, meaning backtests, projections or targets. The checklist gives two exceptions: the communication responds to an unsolicited request for that hypothetical performance, or it goes to a private fund investor one-on-one. The surgeon never asked for a projection and is not a private fund investor, so the letter counts as an advertisement.